**Troubleshooting Claude projects and connectors for sales teams**

**I can't share my project with the team.**
Check two conditions. Sharing a Claude project (a collection of reusable files and instructions) is available on Team and Enterprise plans. In addition, the Project coordinator switch, if you see it while naming a new project, has to be off. The creation sequence is Projects, New project, name the project, confirm the switch is off, Create project, then add files and instructions.

**A teammate opened the shared project but can't find my chats.**
This is expected. Sharing a project does not share the chats you have in it.

**A teammate can open a customer file I uploaded.**
Project files are visible to the people you share with. Leave out any customer file that they shouldn't see.

**Claude can't reach something in the CRM.**
A connector is the link between Claude and a tool such as your CRM, email or calendar, and it operates through your own account. Claude has the same access as you, so check whether you can open the item yourself.

**A scheduled task took an action without asking me.**
In general, your permission setting governs whether Claude requests approval before it saves a draft or changes a record. Scheduled tasks are different, because each has its own approval mode, and a new task may be set to proceed without asking. Open the task and check its mode, and do the same whenever you create another.